Lowering effort on a Claude API request shortens each call because the model spends fewer tokens. Output speed, meaning the rate at which tokens are written, stays about where it was. The seconds saved therefore come from a smaller amount of writing and not from quicker writing. The price of the saving is some capability, so the reduced level needs checking against an eval, a set of test tasks scored for quality, before an application adopts it.